A Claude Code user's favorite model, usage graph and usage streak became viewable on December 10, 2025, through the `/stats` command. That date also brought instant auto-compacting and support for a rules directory at `.claude/rules/`. The three changes were all part of one release, Claude Code version 2.0.64.